Writing a runbook for a bicycle-share operator, an engineer has two steps pinned down: load the database backup, and later start the old server of self-hosted Claude Managed Agents. The middle is a blank box labeled "cleanup".

Three stages fill that box, in this order:

1. **Swap the databases.** The restored copy takes the current database's name, and the current one gains `_upgraded`.
2. **Revoke outdated credentials.** The backup carries the secrets from the time it was taken, and the server can use them as soon as it starts.
3. **Stop schedules and workflows.** Pause scheduled deployments and end any dynamic workflow runs that must not continue.

The third stage is conditional. A backup taken on 0.20.0 or later can hold work that restarts as soon as a server does. If the bicycle-share backup came from an earlier release, the runbook skips that stage and moves on to starting the old server.